**Capping the number of web searches Claude runs**

After seeing its initial results, Claude might search again to follow up, so a single question can lead to several searches with the built-in web search tool. A developer using Claude on Google Cloud's Vertex AI who wants to avoid excessive API calls puts a ceiling on the search count in the tool's schema. The field that holds that ceiling is `max_uses`, set to 5 in this Python example:

```python
web_search_schema = {
    "type": "web_search_20250305",
    "name": "web_search",
    "max_uses": 5
}
```